**Q: I remember setting CLAUDE_CODE_SESSIONEND_HOOKS_TIMEOUT_MS a while back and my hook still died after a second and a half. So that variable is useless, right?**

That experience matches how older Claude Code releases behaved, but it has changed. Before v2.1.268, the variable raised only the overall budget for `SessionEnd` hooks (the hooks that run when a session ends). Any hook without its own `timeout` setting was still canceled once 1.5 seconds had passed. From v2.1.268 on, the value you set in milliseconds both overrides the budget and becomes the timeout for each hook that doesn't define one. So on a current version, this gives such hooks 5 seconds:

```bash
CLAUDE_CODE_SESSIONEND_HOOKS_TIMEOUT_MS=5000 claude
```